**Q: How do I see the Sentry autofix quickstart fix something end to end, and how long should I wait?**

Use the bundled demo, an Express checkout service with a real bug. Copy `demo-app/` out of your `anthropics/claude-quickstarts` checkout and push it as its own GitHub repository:

```bash
cp -r demo-app ~/sentry-autofix-demo && cd ~/sentry-autofix-demo
git init -b main && git add -A && git commit -m "Checkout service"
gh repo create sentry-autofix-demo --private --source . --push
```

Once the rest of setup is done, start the demo with `npm start` and run `npm run break` in it. Find the new issue's short ID with Claude Code's Sentry plugin or in Sentry, then run `npm run fix -- <SHORT-ID>` in the quickstart directory. A fix takes a few minutes, and Seer, Sentry's root cause analysis, can take five by itself.